**Q: I've used plenty of answer keys that just give a letter. What does the `k12-check-for-understanding` guide show under each item?**

Under each item, the teacher guide from Anthropic's `k12-check-for-understanding` skill shows "✓ Correct answer:" with the answer, then an interpretation table. The table has three columns (Response, What it suggests, Suggested next step) and one row per answer choice.

The correct answer gets its own row too:

```html
<tr class="correct-row">
  <td>[Correct answer]</td>
  <td>Student [what they can now do, per the confirmed focus]</td>
  <td>[What extends or advances this]</td>
</tr>
```

That row says what the student can now do, in terms of the focus confirmed for the check, and names a next step that extends or advances it.